A freelance developer has a client who runs online tutoring and wants video lessons to open inside the company's own desktop app, which is built with Electron, rather than in a separate window. She uses Claude and wants guidance written for exactly that setup.

The partner-built Zoom plugin in Anthropic's knowledge-work-plugins GitHub repository has a skill for it, named `zoom-meeting-sdk-electron`. The file sits at `partner-built/zoom-plugin/skills/meeting-sdk/electron/SKILL.md`. It is meant for building Electron desktop apps that embed Zoom meetings through the Zoom Meeting SDK's Electron wrapper.

Its description lists five areas: the Node addon wrapper, JWT auth, join/start flows, settings controllers and raw data integration. To get the skill, she installs the `partner-built/zoom-plugin` directory as a local Claude plugin, whose manifest is at `.claude-plugin/plugin.json`.